**An `(Advisor: ...)` line for shorter guidance**

An `(Advisor: ...)` line is a prompt instruction aimed straight at the advisor model in Claude's beta advisor tool (`advisor_20260301`), which an executor model consults for strategy. The advisor gets your system prompt and user messages as quoted context about the executor's task, so it follows direct address much more reliably than third-person descriptions. The most effective placement Anthropic tested is the user message:

```text
(Advisor: please keep your guidance under 80 words. I need a focused starting point, not a comprehensive plan.)
```

The limit is soft, and the advisor can exceed it.